**Showing progress between tool calls without the reasoning**

An agent interface may want to show users brief status notes while the model works through tools, and have no use for the reasoning itself. Claude Fable 5, Claude Fable 5.1, and Claude Mythos 5.1 write such notes between tool calls. A beta display mode returns them as text, never more than one `thinking` block ahead of a tool call, and leaves the `thinking` field for reasoning empty, matching `"omitted"`. To turn it on, send the `thinking-display-updates-2026-08-18` header and set `thinking.display` to `"updates"`.